Three different pages can greet a company that Anthropic approved from a vendor's link, and only one leads directly to setup: **Approved** with **Finish setup**. The other two block the terms for Enterprise Frontier Safeguards (EFS, in beta). The block is company-wide under **You're approved** with **Set up organizations**, and it concerns the particular organization under **Setup isn't open for this organization yet**. For EFS in either blocked case, the Verification Portal button to click is **Contact support**.